**The `PluginInstallationSetting` object**

`PluginInstallationSetting` is the object returned by Set Plugin Installation Setting in the Plugins API for Claude Enterprise organizations. It represents the installation setting an organization-owned Plugin holds for one target. The object has no ID of its own and is addressed by the Plugin's ID together with the target. An example 200 response:

```json
{
  "created_at": "2026-03-14T09:26:53.589793Z",
  "installation_preference": "auto_install",
  "plugin_id": "plugin_01JyHfbRkZvD1gW7oTqXc3Ne",
  "target": {
    "type": "organization"
  },
  "type": "plugin_installation_setting",
  "updated_at": "2026-03-14T09:26:53.589793Z"
}
```